**Q: Some of the keys in Claude Code fight with my muscle memory. Am I stuck with the default shortcuts, or can I remap them?**

You can remap them. Claude Code 2.1.18, released January 23, 2026, added customizable keyboard shortcuts. To get started, run this command inside Claude Code:

```
/keybindings
```

The feature brought two abilities worth knowing about. First, keybindings could be configured per context instead of only as one global set. Second, you could create chord sequences, meaning shortcuts made of a sequence of key presses. Both were meant for personalizing your workflow. If `/keybindings` is not recognized, run `claude --version` and check that your installation is 2.1.18 or newer.